# Decision guide: catalog, config file, or ad-hoc target in the MCP Inspector

The MCP Inspector (`mcp-inspector`) offers three ways to say which Model Context Protocol servers to connect to. A single run uses only one of them.

**Are these your own servers, which you expect to add to and edit?** Use `--catalog <path>`. The catalog is the Inspector's own writable server list, and the web UI can edit it. The default location is `~/.mcp-inspector/mcp.json`, or the path in the `MCP_CATALOG_PATH` environment variable. If the file is missing, the Inspector creates and seeds it.

**Did someone else write the file?** Use `--config <path>`. This covers a coworker's file, a client application's file, and a file checked into a repo. The session is read-only: the Inspector serves the file as-is and never writes, seeds, or migrates it, and the web UI cannot edit it. The flag has no default path, so you must supply one, and a missing file is an error. `--config` is the option that guarantees the Inspector leaves the file untouched.

**Do you need just one server, with no file?** Name an ad-hoc target, either as a positional stdio command or as a URL.

```bash
mcp-inspector --catalog ./my-servers.json
mcp-inspector --config ./team-repo/mcp.json
mcp-inspector node build/index.js
mcp-inspector --server-url https://api.example.com/mcp --transport http
```

The choices do not mix. `--catalog` and `--config` are mutually exclusive, and the web, CLI, and TUI clients all reject a command that passes both. Neither flag can be combined with an ad-hoc target. Each flag carries the same meaning in all three clients, so the decision between them does not depend on whether you run `--web`, `--cli`, or `--tui`.